# `Unable to connect to API (INVALID_PURPOSE)` in Claude Desktop on 3P

`Unable to connect to API (INVALID_PURPOSE)` is a certificate error in Claude Desktop on third-party (3P) when the app connects through an LLM gateway. It reports that one certificate in the TLS chain behind the gateway's address isn't valid for its purpose. There are two possible causes: a root or intermediate certificate isn't marked as a certificate authority, or the extended key usage of a certificate leaves out server authentication.